**Q: Once Claude has retrieved my lesson, I'd think the standards lookup in the differentiation skill is covered and can be skipped. Is that how it works?**

No. In Anthropic's k12-lesson-differentiation skill, Step 2 (Ground in standards) stands on its own, and the skill states that retrieving the lesson never satisfies it. If the Learning Commons Knowledge Graph, the connector that gives Claude access to academic standards across all 50 states, is connected, Claude must follow the subject's section in `references/learning-commons-kg.md` and call the Knowledge Graph before drafting. Not calling it when it is connected is labeled a critical failure, no matter how the source lesson was obtained. An uploaded, linked or retrieved lesson makes no difference to that requirement.